**`anthropic-version` and `anthropic-beta` headers for Retrieve a Memory (Amazon Bedrock)**

`anthropic-version` and `anthropic-beta` are the two optional headers listed for the beta Retrieve a Memory endpoint of the Claude API on Amazon Bedrock, which fetches one text document from a memory store. `anthropic-version` is a string. `anthropic-beta` is an array of `AnthropicBeta` values. The documented curl example sets them as follows:

```bash
-H 'anthropic-version: 2026-10-21' \
-H 'anthropic-beta: managed-agents-2026-04-01'
```